`design.canva.ai` URLs are the thumbnails that Canva autofill responses return. According to the canva-creator skill in Anthropic's small-business plugin, they expire within minutes, and embedding them as markdown images produces broken "Show Image" placeholders. The skill contrasts them with permanent export URLs, those on `export-download.canva.com` or from the `export-design` MCP tool, which it says do not expire. It treats the export URL as the only type of preview link that is safe to embed.